Organization settings in claude.ai, at claude.ai/admin-settings, is where a Claude Enterprise organization is set up and then managed. A Claude Enterprise organization is the kind for using Claude apps such as claude.ai. The other kind, a Claude Console organization for building with the Claude API, has a different home: it is managed in the Claude Console, at platform.claude.com/settings/organization.